`max_tokens` is a required parameter of `client.messages.create` in the Anthropic Python SDK, and it acts as a safety limit on response length. It works like a budget rather than a goal. In this Vertex AI request, made with an `AnthropicVertex` client, the limit is 1000:

```python
message = client.messages.create(
    model="claude-haiku-4-5@20251001",
    max_tokens=1000,
    messages=[{"role": "user", "content": "What is quantum computing?"}]
)
```

The model, `claude-haiku-4-5@20251001`, writes whatever response it thinks is appropriate and does not try to reach 1000 tokens. It stops if the response would exceed that number.